**Q: Array shape for `agent:` in `sessions->create()`? PHP, Claude Managed Agents.**

Pass an associative array with three keys. `'type'` is the literal string `'agent'`, and `'id'` and `'version'` take the values returned when you created the agent with `$client->beta->agents->create()`:

```php
$session = $client->beta->sessions->create(
    agent: ['type' => 'agent', 'id' => $agent->id, 'version' => $agent->version],
    environmentID: $environment->id,
    asyncTools: ['type' => 'enabled'],
    title: 'Refactor run',
);
```

The agent has to exist before this call. The array is one accepted form among several: `agent: $agent->id` works as well, and so does the typed `BetaManagedAgentsAgentParams::with(id: $agent->id, version: $agent->version)` on PHP SDK 1.0.0+.